**`headersHelper` and the session's primary working directory**

A `headersHelper` is the command Claude Code runs to build headers when it connects to a Model Context Protocol (MCP) server. It runs in the session's primary working directory when the server comes from an agent file in your project, from the SDK's `mcpServers` option or `setMcpServers()` method, or from `--mcp-config`. That holds only until Claude enters a worktree mid-session. For sessions that enter worktrees, write the command with an absolute path:

```json
"headersHelper": "/opt/bin/get-mcp-auth-headers.sh"
```